**Starting a conversation with a Claude Agent SDK V2 session**

To send `'Hello!'` and read the messages that follow using the Claude Agent SDK V2 Session API in TypeScript, three steps are needed in order. A session has to exist first, then the message is sent with `await session.send('Hello!')`, and then `session.stream()` is iterated with `for await`. The function that supplies the new session is `unstable_v2_createSession`, called here with the model set to `'sonnet'`.

```typescript
await using session = unstable_v2_createSession({ model: 'sonnet' });
await session.send('Hello!');
for await (const msg of session.stream()) { /* ... */ }
```